Steps that Auto mode stops in Cowork became easier to see in Claude Desktop v6.28899.2 (2026-11-19). The release made three display improvements. A collapsed step says "Blocked", the line above a group of steps counts the blocked ones, and a blocked file step or agent step opens to show why it was stopped.